Claude ticket routing calls for three things in addition to a Claude API credential. The Anthropic SDK should be installed. A sample set of historical support tickets should be on hand for testing. The developer should also have access to the existing support ticketing system and be familiar with it, since both access and familiarity are listed requirements.